Hana maintains her company's Terraform code. One day the Anthropic API stops accepting a beta header value she had listed on an organization webhook, and she worries that editing the list will recreate the endpoint and force a new signing secret.

On `anthropic_beta_organization_webhook` in the Anthropic Terraform provider, the `betas` argument holds extra values for the `anthropic-beta` header. When that list is the only thing changed, Terraform updates the resource in place, so no replacement happens. For a value the API no longer accepts, the documented fix has two steps. Hana first corrects the `betas` list in her configuration, and then she applies with refresh turned off:

```shell
terraform apply -refresh=false
```